# Worked example: tracing Zoom API calls through `ZoomS2SAuth` in Node.js

`ZoomS2SAuth` is the Server-to-Server OAuth token manager class shown in the authentication-flows guide of the partner-built Zoom plugin, in Anthropic's knowledge-work-plugins GitHub repository. The guide's Node.js usage example takes its credentials from three environment variables and makes two calls:

```javascript
const zoom = new ZoomS2SAuth(
  process.env.ZOOM_ACCOUNT_ID,
  process.env.ZOOM_CLIENT_ID,
  process.env.ZOOM_CLIENT_SECRET
);

const users = await zoom.request('GET', '/users?page_size=300');
const meeting = await zoom.request('POST', '/users/user@example.com/meetings', {
  topic: 'API Meeting', type: 2, duration: 30
});
```

**Getting the token.** The first call finds no cached token and posts to `https://zoom.us/oauth/token`. If that request fails, the class throws an error assembled from the `error` and `reason` fields of the reply.

**Building the URL.** The `request` method appends the path to `https://api.zoom.us/v2`, so the first call goes to `https://api.zoom.us/v2/users?page_size=300`. It carries the header `Authorization: Bearer <token>`.

**Handling the outcome.** Three results are possible:

```javascript
if (!response.ok) {
  const err = await response.json().catch(() => ({}));
  throw new Error(`Zoom API ${response.status}: ${JSON.stringify(err)}`);
}

// Some endpoints return 204 No Content
if (response.status === 204) return null;
return response.json();
```

A failed call produces an error containing the HTTP status and the error body. Status 204, which some Zoom endpoints return, yields null. Any other success is parsed as JSON.

**The same trace in Python.** The guide's Python class uses the same base URL and Bearer header. It reports failures through `raise_for_status()` from the `requests` library, and it returns None rather than parsing JSON when the response has no content.